**`IClosedCaptionController::StopLiveTranscription()`**

`StopLiveTranscription()` stops live transcription in the Zoom Meeting SDK for Windows. It is called without arguments on `IClosedCaptionController`, the caption interface, and its `SDKError` result is `SDKERR_SUCCESS` when the call succeeds. The Zoom plugin's example in anthropics/knowledge-work-plugins wraps it in a short function that first confirms the controller pointer exists and prints a confirmation only on success.

```cpp
void stopLiveTranscription() {
    if (!g_captionController) return;
    
    SDKError err = g_captionController->StopLiveTranscription();
    if (err == SDKERR_SUCCESS) {
        std::cout << "Live transcription stopped" << std::endl;
    }
}
```